A training coordinator at a publishing house, Amir, wants to offer workshops to staff who use Claude least often. He has been downloading the usage ranking and re-sorting it by hand, since it opens with the biggest token consumers.

The Claude API's Get Per-User Token Usage endpoint can rank the rows his way. `order_by` picks the metric from `total_tokens` (the default), `output_tokens`, `requests` or `uncached_input_tokens`. `order` sets the direction, either `desc` (the default) or `asc`. For the fewest requests first:

```http
GET /v1/organizations/analytics/user_usage_report?starting_at=2026-02-01T00:00:00Z&ending_at=2026-03-01T00:00:00Z&order_by=requests&order=asc
```

With neither parameter set, the highest `total_tokens` comes first. Amir's organization must be on a Claude Enterprise plan, and the API key needs the `read:analytics` scope. The endpoint is a legacy report, and `GET /v1/organizations/analytics/usage` is the one for new integrations.